**Q: If I upgrade a classic Claude project and regret it, can I go back with all my new work intact?**

You can go back, but the new work won't come with you. A classic project is the earlier folder-style Claude project, the kind that existed before the redesign reached Team and Enterprise plans in beta on November 30, 2026. Upgrading one to the redesigned kind archives the original, and you can restore that archived original later. Work done in the new project, however, doesn't move back to the restored classic project. The upgrade itself is optional and can be done only by the member who created the project.